**We go below the high-level methods. What low-level code should I audit for `anthropic` 1.x?**

*Experienced with the Python SDK. Our wrapper calls `client.put` and `client.post` directly and branches on return types.*

Both habits match patterns reviewed in a 0.x to 1.x upgrade of the `anthropic` Python SDK.

First, look at `body=` on `client.get`, `post`, `put`, `patch` and `delete` calls. The ones that count pass raw `bytes`, whether as a `b"..."` literal, the result of `.encode()`, or a variable that holds bytes. The variable case requires tracing the value, since the call site alone won't show its type.

Second, search for `isinstance(` and pick out checks against `Stream` or `AsyncStream`. The checks aimed at message streams are the ones to review.